Platform features is the name for the set of Claude Platform capabilities that work across the platform's APIs, such as prompt caching, Citations and the Files API. Belonging to this set does not tell you exactly where a particular feature can be used: each feature's own page states that. Eligibility under zero data retention (ZDR) and under HIPAA readiness is likewise given feature by feature.